**Q: I disabled Anthropic's update emails for our Claude Enterprise members, and shortly afterward one of them forwarded me a tips email. Shouldn't the change be instant?**

Not necessarily. Changes to the "Email updates from Anthropic" setting can take some time to take effect, and members may still receive an email during that period after you turn it off. One message arriving soon after the change doesn't by itself mean the setting failed; the switch position shows what is currently set.

A delay is possible in the other direction too. When an Owner or Primary Owner turns the setting back on, the switch shows as on right away, but the change itself can take longer.